`gotchas.md` is a reference file inside the build-agent skill of Anthropic's Small Business plugin, stored at `small-business/skills/build-agent/reference/gotchas.md` in the GitHub repository anthropics/knowledge-work-plugins. Its opening line describes the contents: "Failure modes that produce a skill nobody uses, or one that does damage unattended." Every entry follows one layout: the name of the gotcha, a "Why it matters" explanation, a bad example and a good example. Entries include hardcoding the example, gating every step and skipping the test run.